A script at a dog-walking marketplace checks on an encryption key that the company registered with Claude Platform on AWS. The author cannot work out what identifier belongs in the URL, and the role's policy was copied from one that points at the production workspace.

Two fixes are needed for these customer-managed encryption key (CMEK) registration calls. First, in this route `{id}` is the AWS KMS key ARN, URL-encoded before it goes into the path:

```text
GET /v1/organizations/external_keys/{id}
```

The `POST` and `DELETE` routes on the same path use the same encoded ARN.

Second, the policy must change. External key IAM actions (`RegisterKey`, `GetKey`, `ListKeys`, `UpdateKey`, `DisableKey`) are account-scoped, so a workspace ARN on them does nothing. The script's statement should allow `aws-external-anthropic:GetKey` with `Resource: "*"`.